**How Three Companies Treat a New Model Release**

A company that builds on Claude has to decide what a new model release means for its product. Anthropic's Problem Solvers page shows three approaches, from Legora, Replit and Cognition.

Legora treats releases as the basis of its strategy. Anthropic describes Legora as the AI-native operating system where legal teams can autonomously plan, execute, review and complete complex legal work end-to-end. Earlier technology changes in the legal industry brought only incremental ways of working. Co-founder and CEO Max Junestrand is betting that every new model release "raises the tide" significantly. In his words: "We're thinking a lot about how to build the boats on top of that rising tide so that our system gets better with every new model released."

Replit treats releases as a matter of scheduling. It chose Claude in early 2024 for its coding capabilities, and that decision evolved into a partnership with a regular pattern. Anthropic brings Replit in on early research previews, Replit builds against what is coming, and when a new model ships, Replit ships the same day.

Cognition treated one release as a test. When the company got early access to a new Claude model, whose version the account does not name, CEO Scott Wu ran it against Cognition's toughest benchmark, and it held up. The two teams had by then spent months trading notes, and the partnership deepened afterward. Wu's assessment was that "the models Anthropic built have been pretty clearly ahead of the curve," and that engineers are "going three, five times faster."